The head of a protein engineering group is preparing for a review meeting. A colleague will ask how each result was obtained, and he wants any AI help his team uses to leave findings he can retrace, rerun and stand behind. He also wants the tool to work where the lab's data already sits.

Anthropic's Claude Science product guide addresses both points. It says that Claude Science, Anthropic's application for the digital steps of life science and currently in beta, is built to run next to the scientist's data. The guide also says it is built to produce results that can be traced, reproduced, and defended. Those three qualities correspond to his worries: following a result back to its origin, getting it again, and justifying it to others. These are Anthropic's stated design aims for a beta product.